**A single object or a stream: handling both in an MCP client**

After a Model Context Protocol (MCP) client POSTs a JSON-RPC request over Streamable HTTP (revision 2026-07-28), the reply arrives either as one JSON object or as a Server-Sent Events stream that belongs to that request alone. Supporting only one of these is not allowed, since clients MUST handle both. The server is required to pick between exactly these two, marked `Content-Type: application/json` for the single object and `Content-Type: text/event-stream` for the stream.